**Streamlit test application for a Claude support prompt**

The Streamlit test application in Anthropic's customer support chatbot example is a small program built from three parts: the prompt, the Anthropic SDK, and Streamlit, a Python framework that supplies the user interface. It exists because it is hard to know how well a Claude support-chat prompt works without deploying it in a test production setting and running evaluations. The application is started with this command:

```bash
streamlit run app.py
```